Conflict management, in Anthropic's clinical-trial-protocol skill, begins with the sponsor reviewing investigators' financial disclosures. If a potential conflict of interest (COI) is identified, it is assessed for whether it could affect data integrity. The skill's preliminary protocols list four mitigation strategies: increased monitoring, independent data verification, excluding the investigator from the study, and disclosing the COI to the Institutional Review Board (IRB) and in publications. The IRB may review and approve or require additional mitigation.